**I assumed the Model deprecations page only lists Claude models that are already being shut down. We run Claude Mythos 5, which is still active, so is there any reason to look at it?**

There is, because the page is broader than its title suggests. "Model deprecations" on Claude Platform gives the lifecycle status and the retirement commitments for every Claude model, so active models are in scope too. You can find it at https://platform.claude.com/docs/en/about-claude/model-deprecations.

Claude Mythos 5 shows what that kind of information looks like. Its status is Active (verification required), and its retirement is set for no sooner than June 9, 2027. Consult the page for the status and commitment of any other Claude model that your application depends on.